**Briefing: TARA, an AI road appraisal tool built with Claude Code**

**What TARA is.** TARA is an AI tool for appraising roads. A transport engineer in Kampala built it with Claude Code. The tool was the subject of a Code with Claude session whose title, going by its page address on claude.com, is "How I used Claude Code to build an AI road appraisal tool."

**The problem it addresses.** According to the Code with Claude session description, appraising a road is slow and expensive work. The description puts the usual duration at weeks and the usual cost in the tens of thousands of dollars.

**What TARA does.** The tool takes dashcam footage as its input and produces a complete economic appraisal of the road. The session description states that one such appraisal takes 5 minutes and costs $6.

**How it was built.** The engineer worked alone and finished TARA in 6 days as a hackathon entry. The session description also names a "three-channel workflow."

**Recognition.** TARA won the hackathon's Keep Thinking Prize. The field was about 500 submissions.

**Reading the figures.** The time and cost numbers for TARA and for conventional appraisal are both claims made in the session description, and they should be attributed to it when quoted.